**Zoom plugin, macOS training example: what does it involve?**

The training operations console is the third of the macOS Meeting SDK scenarios in the Zoom plugin, a partner-built Claude plugin in the GitHub repository anthropics/knowledge-work-plugins. Three points describe it. The console hosts meetings with role-aware controls. It uses breakout and participant controllers. Before broad deployment, it also adds upgrade compatibility checks, so those checks come ahead of a wide rollout. The other two macOS scenarios are an enterprise desktop collaboration app and a media-rich custom meeting app.